**Design note: a support runbook for a team running Claude Code on Amazon Bedrock**

Our developers use Claude Code through Amazon Bedrock. Two behaviors differ from a setup that signs in with Anthropic credentials, and the runbook accounts for both.

**Model availability.** On Amazon Bedrock, and likewise on Google Cloud's Agent Platform, Claude Code can switch to a fallback model (a substitute for the default) when a startup check finds the default model unavailable. It can also switch if the account loses access to that model mid-session. Every quality complaint therefore begins with `/model`, which reveals this switch.

**Escalation.** A developer who has checked the model, the effort level (`/effort`), context usage (`/context`), and `CLAUDE.md` instructions, and who still sees weak responses, runs `/feedback` and states the expected result alongside the actual one. We standardize on this command because its feedback includes the conversation transcript, the fastest way for Anthropic to diagnose a real regression.

Delivery depends on the provider. With Anthropic authentication, `/feedback` sends the transcript and description to Anthropic; the command also offers a prefilled GitHub issue. On Amazon Bedrock, Google Cloud's Agent Platform, Microsoft Foundry, and other third-party providers, or when no Anthropic credentials are configured, it saves a local archive instead. The runbook adds a handoff step for that reason: the developer passes the archive to the platform lead, who sends it to our Anthropic account representative.

**Unrecognized errors.** For an error that is undocumented, or whose suggested fix fails, the developer checks status.claude.com for active incidents and searches existing issues at https://github.com/anthropics/claude-code/issues.